The parts buyer at a repair shop, Mei, wants Claude to check stock on a supplier's site. She has customer orders open in Chrome all day and doesn't want pages opening and changing among her own tabs. She also wants to see what Claude clicks.

The built-in browser in the Claude desktop app suits this. It is a browser panel inside the app, placed next to the task. In it Claude can open sites, read pages, click, type and fill forms, and Mei watches each step as it happens.

The panel has its own tabs and its own history, separate from her browser. Her Chrome stays free for the orders while Claude works in its own window. A request can be as plain as "Check whether this part is in stock on the supplier's site."